Billing and coding guidance documents related to Local Coverage Determinations (LCDs) can be searched through the CMS Coverage MCP connector, using `cms_search_articles`. For an article's complete details, with its codes, modifiers, bill types and revenue codes, the connector offers `cms_article_details`. Anthropic's anthropics/healthcare repository lists this pair of tools in the reference file of its Prior Authorization Review Skill.